Day-by-day spending on Claude Code can be viewed for the whole organization or for each user, through an insight called spend tracking. Adoption patterns can be followed by watching sessions and daily active users, which is the job of activity trends. According to Anthropic's guide "Scaling agentic coding across your organization", both views are part of Claude Code's built-in Activity Metrics.